An Azure administrator at an accounting firm hears from a colleague that their group-based rules for the Claude add-in worked with a fake token on a laptop, yet the real employee tokens carry no group information. He is asked to find the missing setting.

The colleague runs the Python reference bootstrap server for Claude in Office, from Anthropic's `anthropics/financial-services` repository. That server reads membership from the token's `groups` claim, and the claim is not in Entra ID tokens by default. It has to be enabled for the app.

The administrator follows this path: App registration → Token configuration → Add groups claim. For a tenant that doesn't emit the claim, the README also offers another route, which is to replace the `groups = ...` line in `app.py` with a lookup against the internal directory.